Session resources in Claude Managed Agents (beta), meaning attached files, GitHub repositories and memory stores, are resolved while the session is being created. A bad `file_id` or a repository that cannot be reached therefore surfaces on the create call, not partway through the agent's run. In the TypeScript SDK, that call is `client.beta.sessions.create`.